Images do not render reliably in the terminal across different harnesses and clients, whereas an HTML file opens in any browser and is easy to share. For that reason the eval-audit-and-sweep skill from Anthropic's "Picking the Right Model" workshop asks Claude for an HTML report beyond the three PNG charts. Every figure is saved into an `io.BytesIO` buffer, passed through `base64.b64encode`, and embedded as `<img src="data:image/png;base64,...">` together with the table of results for each tested configuration. The resulting single file is named `sweep_report.html`.